**Q: Finance noticed that `attributed_list_price` came back `null` for one of our in-house skills. Did the skill stop costing anything?**

Not necessarily, because missing attribution can produce that result. On November 20, 2026, the Claude Enterprise Analytics API began rolling out a new session rule for Chat and Cowork unified. For chats it reached, the API did not get the names of some skills and plugins that Anthropic did not make, including an organization's own.

In Get Skill Usage, spend for such a skill could leave out those chats. `estimated_overage_spend` could therefore be lower, and `attributed_list_price` could be lower or `null`. The same gap showed up differently in Get Plugin Usage, where the affected plugins could appear with `plugin_name` set to `third-party` instead of their own name.